**Q: Which Definely tools let an assistant move around a contract's structure and pull out text?**

Five of the 20 tools in the Definely plugin, a contract review plugin in the Claude marketplace, serve that purpose:

- `get_document_table_of_contents`
- `get_containing_section`
- `get_items_in_this_section`
- `fetch_text_by_item_name`
- `get_text_of_this_item`

Going by their names, the first three concern navigation (the table of contents, a containing section and the items within a section), and the last two concern retrieving the text of an item. They relate to Definely's description of its MCP (Model Context Protocol) server as giving AI assistants live, deterministic access to contract structure.